`/claude-api latency-optimize` serves more than one style of work. This subcommand of the claude-api skill, which targets time per completed task in Claude API applications, can answer a single question, try a single idea, produce a list of options, supply a link to the right page, or carry out an unattended search for improvements. Each of these five counts as intended use. In every case, the workflow adapts to the way the project already tests and measures things.